Shipping a new version of a weather-widget browser extension involves pinging a staging server and running a linter. The developer wrote these steps down for teammates who work in Claude Code, including a line that installs the linter system-wide.

Claude Code can pick up such a routine as an Agent Skill, stored either personally in `~/.claude/skills/` or per project in `.claude/skills/`. The staging check poses no problem, because a Skill in Claude Code has full network access, the same as any other program on the user's computer.

The install line should change. Global package installation is discouraged in Claude Code, and Skills should install packages only locally to avoid interfering with the user's computer. The developer rewrites the step so that the linter lands inside the extension's project. These conditions belong to Claude Code; on the Claude API a Skill has no network access and cannot install packages at runtime.